**Three back-end tasks and the scope behind them**

Unlinking a customer, finding out whether a customer is linked, and creating user profiles are jobs your back end performs in Linked billing, a Claude Platform beta. It performs them as the app's operator service account, authenticating through a federation rule. The scope those jobs depend on is the one the rule has by default, so leave it in place: `workspace:developer`. Access to the entire Admin API is what `org:admin` would bring, and that scope should stay off the rule.